Before launching a pet-boarding reservation bot, a developer sits down to write the handler for a 404 on follow-up messages. The bot has the Claude API keep each chat through message threads, a beta Messages API feature (header `message-threads-2026-08-12`), and her first draft treats every 404 as a lost conversation.

That draft needs a check at the top. A 404 for an unknown model is not a thread error, so the handler reads `error.details.error_code` first and goes on only when it equals `thread_not_found`.

The recovery then has three steps:

1. Load the complete conversation from the bot's own copy.
2. Send it in a new create request with `system`, `tools` and `"thread": {"type": "create"}`.
3. Use that response's `id` as `previous_message_id` on the next turn.

Should the very next continue request return `thread_not_found` again, the conversation should be sent without `thread`.